**Rejecting an unsupported browser before SDK initialization**

An app can find out whether the browser supports both video and audio before it initializes the web Zoom Video SDK. In the Session Join Pattern example of the Zoom plugin for Claude, a missing capability of either kind stops setup with the error "Browser not compatible". The check is optional, and it belongs to a setup routine that runs one time, on a client that is a singleton. The call that supplies the two flags is `ZoomVideo.checkSystemRequirements()`.

```javascript
// Optional: Check compatibility first
const compatibility = ZoomVideo.checkSystemRequirements();
if (!compatibility.video || !compatibility.audio) {
  throw new Error('Browser not compatible');
}
```